Olu manages IT at a manufacturing plant where software changes go out on the first Monday of each month, after his team has tried them on a few machines. He wants Claude to follow the same calendar instead of changing whenever a new build appears.

By default, Claude Desktop for Windows checks for updates about every four hours and applies them itself, regardless of the version assigned by the MDM, the organization's device management system. To make the MDM the owner of versions, Olu sets the `disableAutoUpdates` policy to 1. The Claude Help Center article "Enterprise configuration for Claude Desktop" gives the policy's location.

From then on, he pushes new MSIX builds through the MDM on his own schedule. He should make this choice before deploying, so that the in-app updater and the MDM don't conflict.